`managed-agents/self-hosted-sandboxes` in the anthropics/claude-quickstarts repository is the current home of the self-hosted sandboxes examples for Claude Managed Agents, Anthropic's hosted runtime for stateful, tool-using agents. The examples previously lived at `managed_agents/self_hosted_sandboxes` in anthropics/claude-cookbooks. They were relocated because they are runnable apps rather than notebooks. Runnable apps belong in claude-quickstarts, and claude-cookbooks keeps the notebook demos.